A front-end engineer at a subscription business is adding live agent help to the sign-up page and first needs the screen-guidance library on the customer's page. The quick start in the Zoom plugin's Form Completion Assistant guide, in Anthropic's knowledge-work-plugins repository, loads the Zoom Cobrowse SDK with a snippet in the page head. The snippet defines the global `ZoomCobrowseSDK` and inserts a non-async script whose URL contains `ZOOM_SDK_KEY`, the app's SDK key, and version 2.13.2. He replaces the placeholder with his own key.

```html
<script type="module">
  const ZOOM_SDK_KEY = 'YOUR_SDK_KEY';

  (function(r, a, b, f, c, d) {
    r[f] = r[f] || { init: function() { r.ZoomCobrowseSDKInitArgs = arguments }};
    var fragment = a.createDocumentFragment();
    function loadJs(url) {
      c = a.createElement(b);
      d = a.getElementsByTagName(b)[0];
      c["async"] = false;
      c.src = url;
      fragment.appendChild(c);
    }
    loadJs(`https://us01-zcb.zoom.us/static/resource/sdk/${ZOOM_SDK_KEY}/js/2.13.2`);
    d.parentNode.insertBefore(fragment, d);
  })(window, document, "script", "ZoomCobrowseSDK");
</script>
```